Two requests are waiting for the Claude admin at a publishing house. An editor wants one tool added, and the admin is happy to agree. A marketer wants another, and the admin has to decide whether to simply say no or to shut that tool out as well.

The Claude Admin API covers both decisions. An admin can approve or deny a connector request, and when denying one, can choose whether the denial also blocks the connector. She can approve the editor's request, then deny the marketer's either with a block or without one.

Approving and denying are writes, which need the `write:connector_requests` scope. Anthropic announced the capability on December 9, 2026, in beta on Enterprise plans. HIPAA organizations aren't included.